**Oversized S3 objects in Bedrock Managed Agents sessions**

An object that exceeds the `s3_object` size limits makes its copy fail in a beta Managed Agents session on Amazon Bedrock. That failure falls under the catch-all type for copies, used whenever a narrower error type does not explain what went wrong. Tool execution in the sandbox is held back until the sandbox manages to start. The matching `session.error` event shows the error type `s3_copy_error`.